Before a Claude Managed Agents session reuses or restarts its sandbox in the NVIDIA OpenShell demo of anthropics/claude-quickstarts, a policy hook can inspect the policy that the OpenShell gateway reports for it, and the same inspection happens just after a sandbox is created. Answering 0 accepts the sandbox. Answering 1 has it deleted along with `/workspace` and replaced, though for a freshly created sandbox that answer refuses the session instead. Every other exit code is a refusal. This checkpoint is the `verify <file>` call to the program set in `ON_WORK_HOOK`, with the policy in `<file>`.